If your self-hosted Claude Managed Agents servers on Kubernetes stay down after the server chart's `helm upgrade`, check how the deployment scales. The servers were stopped on purpose for the maintenance window, and the ordinary upgrade command doesn't restart them in a deployment that uses autoscaling. Such a deployment has to follow a dedicated two-step procedure, named "Autoscaled servers", to start them again.